A marketing director has an assistant that only works when visitors come to the website and open it. He asks whether an agent could also run at set times. Claude Managed Agents (beta), the platform that runs the agent loop, sessions and hosting for agents built on Claude, supports scheduled runs. Carl Johnson, a sales development leader at Anthropic, raised this in his September 30, 2026 article about the company's buying agent, the chat that helps prospects choose and purchase a plan. At that time, customers discovered the agent on Anthropic's website. Johnson said that scheduled runs give the sales team a path to explore other types of customer engagement. He presented it as flexibility for more use cases and a reason for choosing the platform, and he described it as something still to explore.